**Q: Our Windows virtual desktops don't have nested virtualization. A colleague says that rules out Claude Desktop completely. True?**

That's mistaken. You can install and start Claude Desktop on a Windows virtual desktop (VDI) without nested virtualization, which means running a virtual machine inside the virtual desktop. In the Code tab, where Claude Code runs, local, cloud, and SSH sessions all work without it.

Two things do need it: Cowork, which handles longer agentic work, and WSL sessions. Each of them uses a virtual machine inside the virtual desktop, and that virtual machine requires nested virtualization. If your developers only use local, cloud, or SSH sessions in the Code tab, your current setup meets this requirement.